**Three flags of the commercial-legal cold-start interview, compared**

In Anthropic's anthropics/claude-for-legal repository, the commercial-legal plugin's setup skill is invoked as `/commercial-legal:cold-start-interview`. It writes the team practice profile, a file at `~/.claude/plugins/config/claude-for-legal/commercial-legal/CLAUDE.md` that describes how the team handles contracts. Three flags control how much of that setup runs again.

| Flag | What re-runs | What changes in the profile |
|---|---|---|
| `--redo` | The interview, on an already-configured plugin | The file is overwritten after a diff is shown |
| `--check-integrations` | Only the availability check for CLM (contract lifecycle management), e-signature, document storage and Slack | `## Available integrations` |
| `--side sales` or `--side purchasing` | Only the playbook questions for that side | `### Sales-side playbook` or `### Purchasing-side playbook`, plus the `**Active side:**` marker |

`--redo` is the broadest of the three. Without it, a populated profile leads the skill to have Claude ask whether the user wants to re-run the interview, with a warning that doing so overwrites the file.

`--check-integrations` asks no interview questions. It suits the moment when a user connects or disconnects an MCP (Model Context Protocol) connector and wants the plugin to notice without repeating full setup.

`--side` leaves out practice setting, role, integrations, team details and the escalation matrix, because these are side-agnostic. It serves a user who picked "both" at setup and now wants to build the second side, or one who wants to rebuild a side without disturbing the other. After the run, the `**Active side:**` marker in `## Playbook` reads `sales`, `purchasing` or `both`, according to which sides are populated.